Capacity commitments for Priority Tier, the Claude API service tier that is prioritized over all other requests, are off the market: Anthropic no longer offers them for purchase. An organization that already has one keeps its access to Priority Tier up to the end date of its contract. Anyone who needs guaranteed capacity is directed to contact sales at https://claude.com/contact-sales. Service tiers in general are marked legacy.